**Decision guide: can your authorization server accept workload authorization grants?**

A workload authorization grant is a JWT that a self-hosted Claude Managed Agents deployment signs and trades for an access token to an MCP server. Before you accept these grants, work through the questions below as the authorization server's administrator.

*Can the server validate the grant itself?* It must verify an `RS256`, `ES256`, `ES384`, or `ES512` signature, and check the `typ` header, `aud`, `exp`, and `jti`.

*Can it identify the agent?* The pair of claims `iss` and `agent_id` must name an agent that the deployment's operator listed for you. A server that can only match on `sub` falls short, because `sub` can change. Matching on a claim that agents share is also ruled out.

*Can it authorize the agent?* It must confirm that the agent can use the MCP server in the `resource` parameter. It must also confirm that the agent can have what the `scope` parameter requests, or your default when `scope` is absent.

*Does either server have several tenants?* This applies to your authorization server and to the MCP server.

If any check is impossible, or if either server serves several tenants, don't accept grants. Have the deployment's operator ask their Anthropic account team first.

*Is the server Keycloak?* Keycloak, an open-source authorization server, is the single exception. It lacks the `typ`, `agent_id`, and `resource` checks, but a dedicated setup for workload authorization grants makes up for them. That setup replaces steps 1 to 6 of the general procedure for trusting a deployment, which cover keys, tokens, audiences, metadata, and client registration. The last step, handing your details to the operator, still applies.